"Create Example Output" is Step 6 of the ppt-template-creator skill, which belongs to the financial-analysis plugin in Anthropic's anthropics/financial-services repository and converts a user's PowerPoint template into a reusable skill. At this step Claude is told to generate a sample presentation that validates that the new template skill works. The sample is then saved alongside the skill for reference. Step 6 follows the writing of SKILL.md and precedes packaging.